# A pairing conversation about changing just one session

Priya and Tomas are working on a service built on Claude Managed Agents, which is in beta.

**Tomas:** One customer's session is live and needs an extra MCP server. Should I update the agent?

**Priya:** The agent is the persisted config with the model, system prompt, tools, MCP servers and skills, and all our sessions reference it. An update that changes it bumps the version. The live session keeps the version it pinned, so it would never see your change.

**Tomas:** And the other customers?

**Priya:** Their new sessions would pick up the latest version, unless they pin one with `{type: "agent", id, version}`. You would affect everyone except the session you care about.

**Tomas:** What reaches the running one, then? I thought we only sent it user messages and tool results and read the events it streams back.

**Priya:** That is the normal traffic. For configuration, `sessions.update()` changes `tools` or `mcp_servers` on a single running session, and the agent object stays as it is.

**Tomas:** Could I add `vault_ids` in the same call?

**Priya:** No. `vault_ids` attaches at session creation only.

**Tomas:** Suppose I start a new session for them with a different prompt. I pass `system` to `sessions.create()`?

**Priya:** Not at the top level. `model`, `system` and `tools` belong to `agents.create()`. For a one-session difference in any of those, you override the agent configuration for that session.